**Q: A teammate told me that I don't need to run any command to get support analysis out of the Intercom plugin for Claude Code, because it starts by itself. Is that true, and what does it give back?**

Your teammate is right. The skill responsible is called Intercom Analysis, and it activates automatically when you ask questions about your support data. After it triggers, it retrieves conversations from your connected Intercom workspace and identifies the themes that recur across them. It then produces pattern reports, and those reports come with prioritized recommendations. The trigger is the question itself, so asking Claude Code about your Intercom support data is enough to bring the skill into use.